**Can I rename the databases while the cluster is still up?**

*My clients are already stopped, so I assumed I could swap in the restored database for self-hosted Claude Managed Agents on Kubernetes with the pods still running. Is that safe?*

Stopping the clients isn't enough. On Kubernetes, shut down the whole self-hosted Claude Managed Agents deployment before the swap, meaning the step where the restored database takes the current one's name. If you skip the shutdown, sessions that were created after the backup can lose their files before you've had the chance to copy them.

Work in this order. Begin with the dispatcher, the component that manages sandboxes, and end the sandbox pods, doing this for every environment. Next, stop the servers. Rename the databases only after both are down.